**Porting notes: carrying a forced `get_weather` call from Python to other Claude SDKs**

Forced tool use makes Claude call a tool even when it could answer directly. The Python version below is the starting point for the port.

```python
client = anthropic.Anthropic()

tools = [
    {
        "name": "get_weather",
        "description": "Get the current weather in a given location",
        "input_schema": {
            "type": "object",
            "properties": {
                "location": {
                    "type": "string",
                    "description": "The city and state, e.g. San Francisco, CA",
                }
            },
            "required": ["location"],
        },
    }
]

response = client.messages.create(
    model="claude-opus-5",
    max_tokens=1024,
    tools=tools,
    tool_choice={"type": "tool", "name": "get_weather"},
    messages=[{"role": "user", "content": "What's the weather like in San Francisco?"}],
)
```

Three pieces cooperate here. The `tools` list defines `get_weather`, `tool_choice` names it with the type `tool`, and the model, Claude Opus 5, accepts forced tool use. The result is a call to that tool.

**What changes with the language.** The parameter name follows the SDK:

| SDK language | Parameter name |
| --- | --- |
| Python | `tool_choice` |
| Java | `toolChoice` |
| PHP | `toolChoice` |
| C# | `ToolChoice` |
| Go | `ToolChoice` |

**What to preserve: the model.** A port is a tempting moment to swap models. Claude Fable 5.2 and 5.1, Claude Mythos 5.2 and 5.1, Claude Opus 5.6 and 5.5, and Claude Sonnet 5.6 and 5.5 return a 400 error for a forced call regardless of thinking settings. Claude models outside that group, `claude-opus-5` among them, accept it.

**What to inspect: shared thinking defaults.** If the new client adds thinking to every request, find out which kind. On models that accept forced tool use, adaptive thinking works with the forced call. Manual extended thinking, written `thinking: {type: "enabled"}`, makes the request return an error, so that setting has to be removed from this call.